Before shipping, the engineer of a film-festival program builder lists what could go wrong with letting one long answer run over several requests. The product writes hundreds of synopses and sometimes asks for them in a fixed output format.

Two trade-offs of Resumable Messages (beta, header `resumption-2026-10-08`) belong on that list. The first is cost. Each resuming request counts the turn's earlier output as input, and the API bills every request that it serves, retries included, so the turn needs a budget.

The second is fewer chances to pause. Some requests, such as those with a strict tool or an output format, pause at fewer points and can stop with no resumption token. The formatted synopsis jobs therefore need a branch for responses whose `stop_details` has no `available` token, where the code checks `stop_reason`.